When a parallel subagent finishes investigating in Anthropic's Python orchestration mode example for the Claude API (`claude-opus-5-6`), its instructions call for one structured report, for instance:

```json
{
  "summary": "The file defines a recursive fib function. It prints fib(10).",
  "findings": [
    {"claim": "fib calls itself twice for n of 2 or more.", "evidence": "sample.py, line 2", "severity": "info"}
  ]
}
```

Both top-level fields are mandatory, as are all three fields of every finding. The summary runs two or three sentences, a claim is one sentence, evidence cites a file, line or command output, and severity is `high`, `medium`, `low` or `info`. Sending this once through `report_findings` ends the task.